Destructive verbs in a Claude Cowork prompt are words like "cut" and "update" that have more than one reading. "Cut the section" might mean remove it from view or delete it from the file. "Update the file" might mean rewrite it or add to it. Whenever the wrong reading would be irrecoverable, the prompt should say exactly what is meant, for example "Remove the section from the draft, but keep the file" or "Add a new appendix; don't rewrite the existing sections."